**Two new requirements landed. Does my first redirect stay the same?**

*Our Sign in with Claude login works. Product now wants (a) a fresh ID token some time after login, and (b) logged-in customers able to add Claude as another way to log in. I assumed both are handled after the callback.*

Both change Step 1, the step where your back end sends the user to `auth.claude.com` to sign in.

For (a), ask for a refresh token, which is what you need in order to get a new ID token later. For (b), where the user is already logged in to your product and is adding Claude as a login, start the flow from a form, not a link.

One other case alters this step: a pushed authorization request, which keeps the URL's values out of the browser. The service is in beta.